Version 2.1.317 of Claude Code is the minimum for self-hosted runners that are meant to run PR Steward on GitHub pull requests. Older runners keep PR Steward from starting, and it names the required version in a comment on the pull request. The update is a job for the person or team that operates the self-hosted environment. After the runners are updated, a `@claude steward` comment asks PR Steward to start.